A report on Claude Enterprise invitations that were never accepted needs two states, `pending` and `expired`, and leaves out `accepted`. The Admin API mixes all three states by default, ordered from most recent to oldest. Narrowing the result means repeating a query parameter, one time for each state:

```
GET /v1/organizations/invites?statuses[]=pending&statuses[]=expired
```

That parameter is `statuses[]`. The request requires a key with the `read:members` scope, and the unfiltered Python SDK call is `client.organization.invites.list(limit=20)`.